"Using LLMs to secure source code," Anthropic's guide on securing code with Claude Opus, quotes one team on its most common patch failure: "The recommended patches tend to be as restrictive as possible, to the point that they would break connections with other services. It would address the issue, but break the dependencies that allow the service to work in the first place." In that team's experience, the vulnerability was handled but the service lost what it relied on.